The default retry policy of the Anthropic Rust SDK (beta) allows up to two retries, which makes three attempts in all. It covers connection errors, timeouts, 408 Request Timeout, 409 Conflict, 429 Too Many Requests and 5xx server errors. Some create methods follow a narrower rule so that they don't produce duplicate resources. `client.messages().batches().create()` is one of them: the SDK retries it only after a 429 or when it can't connect.